**Every Claude coordinate is off after switching models**

*We moved to a different Claude model, and now all our rescaled points are shifted. No errors anywhere. Our conversion code hasn't changed in months, so what broke?*

Check whether the new model is on a different resolution tier. Your conversion code recomputes the size Claude resized the image to, using an edge limit in pixels and a limit on visual tokens (one token per 28x28 pixel patch). Those limits must match the model you actually called:

| Tier | Edge limit (`max_edge`) | Token limit (`max_tokens`) |
|---|---|---|
| Standard | 1568 | 1568 |
| High-resolution | 2576 | 4784 |

These names are arguments to your own resize calculation. With the wrong tier's values, you recover the wrong resized dimensions, and every coordinate shifts silently.